**Header checklist for attaching an MCP server after the first turn**

Before attaching an MCP connector server to an ongoing Claude Messages API conversation, a beta capability, check the request's headers on three points. The request needs exactly two relevant beta headers. Those same two must appear again on each request that carries the conversation forward. The MCP one comes in two dated versions, of which you send only one, after checking that your platform accepts it. The first header is `inline-tools-2026-09-15`, and the second is either `mcp-client-2026-11-21` or `mcp-client-2026-09-15`.